Suppose a team is about to move its Claude app to a new model, rewrite the prompt, or give the app another tool. The team will want to know whether the app got better as a result. Answering that takes a measurement of how well the app works, usually set up ahead of the change. That measurement is called an eval, and `/claude-api build-eval` in the `claude-api` skill helps create one.